# Review exercises: parallel tool calls in a hand-written Claude loop

These exercises concern an agent written with the Anthropic Python SDK and `claude-opus-5-6`. A `tool_use` block is Claude's request to run a tool, and a `tool_result` block returns the output.

**Exercise 1.** A loop picks its call with `next(block for block in response.content if block.type == "tool_use")`. Which request argument accompanies that style in Anthropic's agent tutorial?

*Answer.* `tool_choice={"type": "auto", "disable_parallel_tool_use": True}`, sent with every request. The tutorial's parallel version leaves `tool_choice` out and handles each `tool_use` block it finds.

**Exercise 2.** Write the loop for the parallel version, given `client`, `tools`, the history list `messages` and a first `response`.

*Answer.*

```python
while response.stop_reason == "tool_use":
    tool_results = []
    for block in response.content:
        if block.type == "tool_use":
            result = run_tool(block.name, block.input)
            tool_results.append({
                "type": "tool_result",
                "tool_use_id": block.id,
                "content": json.dumps(result),
            })
    messages.append({"role": "assistant", "content": response.content})
    messages.append({"role": "user", "content": tool_results})
    response = client.messages.create(
        model="claude-opus-5-6",
        max_tokens=1024,
        tools=tools,
        messages=messages,
    )
```

**Exercise 3.** One response holds three `tool_use` blocks. How many user messages does that pass add?

*Answer.* One. It contains three `tool_result` blocks, and each `tool_use_id` copies the `id` of its own call.

**Exercise 4.** What does `run_tool` do, and what does it return for a name it does not know?

*Answer.* It is the dispatcher, which branches on the block's `name` and works with its `input`:

```python
def run_tool(name, tool_input):
    if name == "create_calendar_event":
        return {"event_id": "evt_123", "status": "created", "title": tool_input["title"]}
    return {"error": f"Unknown tool: {name}"}
```

**Exercise 5.** Where does the code set the total number of tool calls?

*Answer.* Nowhere. The loop may make one pass or several according to how `claude-opus-5-6` splits the work, and `stop_reason` signals the end.